To confirm which identity you are using in Claude for Government and how much access it carries, open the tab named Account. It is meant for every Claude for Government account holder. Expect to look things up there and not to change them: the information is displayed in read-only form, so a mistaken detail cannot be fixed by typing over it.